A games studio uses Claude to port hundreds of small gameplay scripts to a new engine, and each script has a unit test. To avoid failures, the tools engineer runs every port at `high` effort and accepts the bill.

Those tests make a cheaper plan possible on Claude Platform. Effort is a level chosen for each request that trades cost for intelligence. When outputs can be checked by tests or a verifier, use two passes:

1. Run every script at `low` effort.
2. Check each result with its test.
3. Re-run only the failures at `high` effort.

In Anthropic's tests, this cost about 40% less than running everything at `high`, and the pass rate was the same. The plan depends on the check, since the check identifies which outputs need the second run. Anthropic's figure is directional, so the studio should compare both plans on its own scripts.